**Finding skill entries and an expiry timestamp in a Claude Messages API response**

A list of skills and an expiry timestamp appear together in one object of the sample reply to `POST /v1/messages` on the Claude Messages API. Each skill is described by three keys, `skill_id`, `type` and `version`, as in this entry:

```json
{"skill_id": "pdf", "type": "anthropic", "version": "latest"}
```

Such entries form the `skills` array. Beside that array are `expires_at`, which holds the timestamp, and `id`, whose value carries the prefix `container_`. The object that groups all three is the top-level `container` field.